A product analyst sees that her team's AI-generated lessons earn a healthy overall score, yet teachers keep saying the tasks feel too easy. One number isn't showing her the problem. The rubrics in the GitHub repository anthropics/k12-teacher-skills are built so that criteria score independently. A failing `R2`, a criterion in the Rigor category, says something specific about cognitive demand, not just that the output is "bad."

The repository's evals README suggests that, depending on the situation, an evaluator consider tracking per-criterion pass rates across a prompt suite rather than relying on aggregate scores. Its reason is that aggregate pass rates can mask meaningful gaps. The analyst would run her set of prompts, score the outputs, and record how often each individual criterion passes. A weak result on `R2` would then be visible by itself.